**Q: I'm hand-writing an MCP client over Streamable HTTP. Is `Accept: application/json` enough?**

No. Under revision 2026-07-28 of the Model Context Protocol (MCP), the client MUST include an `Accept` header that lists both `application/json` and `text/event-stream` as supported content types:

```http
Accept: application/json, text/event-stream
```

A server may answer a request with a single JSON object or with a Server-Sent Events stream, and the client has to support both. The client MUST also include the request metadata headers on each POST to the MCP endpoint, which is the server's single HTTP path. One caveat applies: this revision does not define header requirements for POSTs that carry a JSON-RPC notification.